**Having Claude add a feature to a mod you already wrote**

Suppose your Claude Code mod, a plugin built around a JavaScript or TypeScript hooks module, counts tool calls, and you want a command that resets the count. A request such as `add a /tally-reset command to this mod that sets the tally back to zero` leads Claude to modify the hooks module, check it with `claude plugin validate`, and repair reported problems. At the end of the turn the mod reloads and `/tally-reset` can be typed immediately. For this to happen within one session (Claude Code v2.1.287 or later), launch it with `--plugin-dir` set to the mod's folder:

```bash
claude --plugin-dir ./first-mod
```